**Q: Our logo is an SVG. Can I inline that as my MCP App's icon for Claude?**

No. If you put an inline SVG entry in your server's `serverInfo`, Claude strips it out. A declared icon, which Claude can show for your MCP App in place of the connector's icon or the listing's logo, has to use one of two formats:

* `data:image/png;base64,`
* `data:image/jpeg;base64,`

Export the logo as a PNG or JPEG, base64-encode it, and set the resulting `data:` URI as the icon's `src`. Note that declared icons aren't available in every organization or conversation, so the right format is required but doesn't guarantee that the icon appears everywhere.